**Alt text for a museum's online collection**

A regional museum publishes thousands of artifact photos on its website, and Owen has to write screen-reader descriptions for them. His script fetches each photo, encodes it and embeds it in a Messages API request to Claude Opus 5.6 (`claude-opus-5-6`).

Since the photos are hosted online, Owen can reference them instead. In the `image` content block, he sets the source type to `url` in place of `base64`, and the request points to the hosted picture.

Two conditions apply. The organization setting **Allow images and PDFs by URL** must be on. It is on by default, but an organization admin can turn it off. Platform matters too: Amazon Bedrock and Claude Models on Google Cloud (Google managed) accept only base64-encoded image sources, so on those platforms Owen would keep his encoding step.